Changing an agent's system prompt and starting a session for a user are handled by different owners in the recommended Claude Managed Agents arrangement. The prompt change is an update to the agent, so it goes through the Anthropic CLI, with definition files synced by `ant apply`. Starting the session is the job of application code, for example a Go service holding the stored agent ID. The CLI's create and update work is called the control plane, and the application's session work is called the data plane.